Three random values get saved whenever a guest starts a Claude login on a campsite reservation site, and a search of the Python code shows that one of them, `nonce`, is written but never read. The developer had assumed that the token library took care of it.

With Sign in with Claude, currently a Beta Service that can change, that comparison belongs to the app. The back end creates the `nonce` when the sign-in begins, stores it with the browser session and sends it in the authorization URL. The ID token, a JSON Web Token (JWT) signed by Anthropic, must carry a `nonce` claim equal to the stored value. Otherwise the token is rejected.

After the JWT library verifies the signature, the site adds its own check, where `claims` holds the verified claims and `stored` holds the session values:

```python
if claims.get("nonce") != stored["nonce"]:
    raise ValueError("nonce does not match")
```